**Q: How do I switch on Mantle in Claude Code? Some of us use Zsh, some PowerShell.**

Mantle is the Amazon Bedrock endpoint that uses the native Anthropic API shape. Make sure your AWS credentials are configured first, then set two environment variables: `CLAUDE_CODE_USE_MANTLE` and your AWS region.

Bash or Zsh:

```bash
export CLAUDE_CODE_USE_MANTLE=1
export AWS_REGION=us-east-1
```

PowerShell:

```powershell
$env:CLAUDE_CODE_USE_MANTLE = "1"
$env:AWS_REGION = "us-east-1"
```

Start Claude Code and run `/status`. A provider line reading `Amazon Bedrock (Mantle)` means it worked. Your IAM identity also needs `bedrock-mantle:CreateInference` and `bedrock-mantle:CountTokens`, because the ordinary `bedrock:` actions don't apply to Mantle.